Before sending 8,000 song-lyric annotation requests that all open with the same musicology glossary, a music-streaming developer asks how to get the glossary processed once, ahead of the crowd.

The tools are the Message Batches API, which handles requests asynchronously, and prompt caching with the 1-hour cache, which keeps a processed prompt prefix available for reuse. After gathering the requests that share the prefix, the developer submits a batch holding a single request that contains the glossary and a 1-hour cache block. That job writes the prefix to the 1-hour cache. It is the opening move in the most cost-effective way to use that cache with batches; the other 7,999 requests go out as soon as the job completes. Batch requests can run concurrently and in any order, so cache hits stay best-effort.